ChartMogul's plugin in the Claude marketplace lists four benchmarking tools among the tools of its MCP server. Their names are `benchmarks`, `benchmarks_metadata`, `benchmarks_segmented` and `account_retention_for_benchmarks`. They sit alongside tools for recurring revenue, churn, cohorts and cash flow in a plugin described as analyzing subscribers, recurring revenue and churn.